**I've used Apollo's search filters for years. When I describe my targets in plain English to `/apollo:sequence-load`, which parameters do they end up in?**

The `sequence-load` skill in the Apollo plugin for Claude Code and Cowork pulls five kinds of targeting criteria from your request and maps each to an Apollo search parameter:

- Job titles go to `person_titles`.
- Seniority levels go to `person_seniorities`.
- Industry keywords go to `q_organization_keyword_tags`.
- Company size goes to `organization_num_employees_ranges`.
- Locations go to `person_locations` or `organization_locations`.

Location is the only one with two possible parameters. The skill then passes the extracted criteria to Apollo's people search to find candidates for the outreach sequence.